A smart laundromat operator has discontinued its first-generation machines, and Claude no longer needs the reference repositories it could read from Slack. The developer hunts for a delete call for each one.

Removal in the Claude Tag API (beta, header `experimental-claude-tag-2026-10-21`, Claude Enterprise organizations only) works through an update to the Claude Tag Bundle, which grants GitHub access wherever it is attached in Slack. To drop one repository, send its list without it. To drop every entry of a list, send it empty, as this Python call does:

```python
client = anthropic.Anthropic()

result = client.beta.organization.claude_tag.bundles.repositories.update(
    "capp_011CZkZjLP1cWxj5EtMmdgbq",
    read_only_repositories=[],
)
```

The write access list wasn't sent, so it stays as it was. Before running the call, the developer checks for access that a removal leaves behind, such as another Bundle that grants the same repositories.